**Settings-based auth on a TypeScript resume from external storage**

An app that signs in through `apiKeyHelper` or other auth in its user `settings.json` still authenticates when the TypeScript Claude Agent SDK resumes a session from a store. The run uses a temporary config directory, but the SDK fills it with the user settings file, `.claude.json`, and credentials taken from the real one. Versions earlier than v0.3.222 left the settings file out and brought over just the other two. This seeding happens when a `SessionStore` passed as `sessionStore` returns the transcript.